**Q: Upgraded anthropic-sdk-ruby and `external_id` vanished from beta user profiles. Where did it go?**

It was removed in Anthropic Ruby SDK 2.18.0, released 2026-12-07. Use `external_user_details.reference_id` in its place.

Two other fields left beta user profiles in that release, so check for them while you're editing. The full mapping is:

- `external_id` is replaced by `external_user_details.reference_id`.
- `external_user_onboarded_at` is replaced by `external_user_details.onboarded_at`.
- `trust_grants` is replaced by `programs`.

The type for `trust_grants` was removed along with the field, so code that refers to that type needs updating too. These were removals, not deprecations, so on 2.18.0 and later the old names are gone from the beta resource.